**Q: A colleague told me Anthropic's own recorded sessions at Code with Claude London were all about Claude Code. Is that accurate?**

No. Two of the Anthropic sessions recorded at Code with Claude London on May 19, 2026 name Claude Code in their titles: "What's new in Claude Code" (Ralph Ramos) and "Beyond the basics with Claude Code" (Daisy Hollman). Others took up different subjects. Ravi Trivedi presented "Memory and dreaming for self-learning agents," Lucas Smedley gave "Picking the right model," and Dan Cary gave "Designing with Claude: From prompt to production." Michael Cohen and Harrison Stall presented "How to get to production faster with Claude Managed Agents." The opening keynote, with Angela Jiang, Boris Cherny, Cat Wu, Katelyn Lesse and Lisa Crofoot, was also recorded.